**How to run a very long thinking request on the Claude API**

1. **Look up the model's output maximum.** `max_tokens` limits thinking and text together. Claude Opus 4.5 and Claude Haiku 4.5 top out at 64K output tokens. The maximum is 128K on Claude Opus 5.6, 5.5, 5, 4.8, 4.7 and 4.6, Sonnet 5.6, 5.5, 5 and 4.6, Haiku 5.5, Fable 5.2, 5.1 and 5, Mythos 5.2, 5.1 and 5, and Mythos Preview.

2. **Stream if your SDK requires it.** Five SDKs refuse a non-streaming request that asks for more than 21,333 tokens. Python raises `ValueError`, TypeScript raises `AnthropicError`, Ruby raises `ArgumentError`, and Rust and Go return an error (Go's field is `MaxTokens`). This check belongs to the SDKs, and the API has no such rule. The C#, Java and PHP SDKs and the CLI never refuse for these Claude models, so the request runs until its timeout.

3. **Estimate the amount of thinking.** Responses take longer when Claude thinks. Past roughly 32,000 thinking tokens, a request can run into timeouts and connection limits, and batch processing is the way to send it.

4. **Use the extended output beta if 128K is too small.** This beta lifts the ceiling to 300K tokens in batches. It covers Claude Opus 5.5, Opus 5, Opus 4.8, Opus 4.7, Opus 4.6, Sonnet 5.5, Sonnet 5, Sonnet 4.6 and Haiku 5.5. It isn't available on Claude Opus 5.6, Sonnet 5.6, Opus 4.5, Haiku 4.5 or Mythos Preview.

For example, a job on Claude Opus 5.5 that may need 200,000 output tokens has to run as a batch with the extended output beta.